**Q: Claude apps gateway on v2.1.284+, but one model in Claude Desktop's picker has no 1M context choice while the others do. Why?**

Two conditions keep a `models` entry in `gateway.yaml` from getting the automatic 1M option.

First, an upstream that can serve the entry may map it to a model without 1M support. That includes an upstream the gateway reaches only on failover, so check every provider in the entry's `upstream_model` map and not only the primary.

Second, neither the entry's `id` nor any of its `upstream_model` values may name a Claude model. A custom alias routed to an application inference profile ARN is the typical case. For that one, you can add a second entry with `[1m]` appended to the ID, but only for a model your upstreams serve at 1M.